The Deepgram example in the Zoom plugin's AI Integration guide (Anthropic's knowledge-work-plugins repository) shows how to transcribe meeting audio with an external speech-to-text service. It creates a live transcriber with punctuation, interim results and `en-US`, forwards every audio chunk from RTMS (real-time media access) with `transcriber.send()`, and reads the text when `transcriptReceived` fires.

```javascript
const deepgram = new Deepgram(DEEPGRAM_KEY);
const transcriber = deepgram.transcription.live({
  punctuate: true,
  interim_results: true,
  language: 'en-US'
});

rtmsClient.on('audio', (audioChunk) => {
  transcriber.send(audioChunk);
});

transcriber.on('transcriptReceived', (data) => {
  const transcript = data.channel.alternatives[0].transcript;
  processTranscript(transcript);
});
```